**Which error codes can tool search produce? I've wired my timeout handling to `execution_time_exceeded`.**

That branch won't fire. The Claude API defines `execution_time_exceeded`, but the tool search tool never returns it and reports a timeout as `unavailable`. Move your timeout handling there.

Execution failures arrive in a 200 response, inside a `tool_search_tool_result_error` object. Its `error_code` can be one of these:

- `invalid_tool_input` means that the search input was invalid, such as a malformed regex or a pattern longer than 200 characters.
- `unavailable` means that the search couldn't run, for example because of a timeout or because the service was unavailable.
- `too_many_requests` means that the rate limit for tool search operations was exceeded.